**Q: I've been getting by with one carefully written prompt for my Claude agent on Azure. Is there a webinar that shows how to go further than that?**

Yes. "Claude in Microsoft Foundry: Tool Integrations in Practice" is an on-demand webinar on claude.com that addresses this situation. Its premise is that "a single well-crafted prompt only gets an agent so far," and it shows how to extend agents with the tool integrations available for Claude in Microsoft Foundry hosted on Azure. The session builds workflows from scratch. Along the way it covers the setup choices that matter most and how to get them right from the start. The featured speakers are Amanda Wong (Applied AI at Anthropic) and Haoran Cheng (Product Manager at Microsoft).